A developer at an advisory firm needs to adjust slide details in code and wants known-good examples of the markup inside a PowerPoint file. The GitHub repository anthropics/financial-services has such a document at `plugins/agent-plugins/pitch-agent/skills/pitch-deck/reference/xml-reference.md`. It is titled "PowerPoint XML Reference" and belongs to the pitch-deck skill of the Pitch Agent, one of the repository's named workflow agents.

The file holds XML patterns for programmatic PowerPoint editing, to be used when working directly with the OOXML format, the XML behind PowerPoint files. Its scope is narrow on purpose. In its own words, the patterns are "for **reference and targeted modifications**, not wholesale element construction." The developer can consult them to understand an element or change one of its properties, but the reference sends the building of new tables and shapes to the python-pptx library.